The pricing method of proposal-builder, a skill in Anthropic's small-business plugin, defines what makes a past job a good comparable for pricing a new one. The earlier job should match on three things: the type of work, the rough scale and the customer type. On quantity, the method says that two or three comparables are plenty, and that a single one is thin but usable provided it is close to the new job.